The `peer-video-state-change` event in the Zoom Video SDK for Web does not cover participants whose video was already on when a user joined. The Zoom plugin's video-rendering guide warns that after a mid-session join the app receives no such event for those people and must render their videos manually. The guide's example does this with a function called after the user's own video starts:

```javascript
await startOwnVideo();
await renderExistingParticipants();
```